Three to five approved PMAs, with priority given to recent approvals, form the evidence Claude gathers for a Class III device in Anthropic's Clinical Trial Protocol skill (anthropics/healthcare). Each record from the PMA Database supplies the trial design (RCT or single-arm, and sample size), the primary endpoint with its success criteria, the number and duration of pivotal trials, and any post-approval conditions. Claude also notes the PMA number, device name, manufacturer and approval date. This work, limited to Class III, is Step 2A.3a, the PMA Research Track.